**Why one Claude API call can't automate a workflow**

Send a request to the Claude API and exactly one response comes back. That is enough for a standalone question, but automation asks for more. Claude has to take an action, see what came of it, choose the following step and carry on from there. Since a lone call ends with its reply, those steps have to be spread over repeated calls. The name for this cycle of acting, checking the result, deciding what's next and continuing is an agentic workflow.